A telecom's field-service team is giving Claude access to its dispatch tools from a cluster whose outbound traffic goes through `proxy.example.corp`. The engineer knows the address but not where the chart expects it, and his first draft sets it in only one place.

In the Helm chart for an MCP tunnel in Claude Enterprise, the forward proxy's address goes in twice: once for the setup component and once for the tunnel client. Each has an `extraEnv` list that takes the `HTTPS_PROXY` variable:

```yaml
setup:
  extraEnv:
    - {name: HTTPS_PROXY, value: "http://proxy.example.corp:3128"}
tunnel:
  client:
    extraEnv:
      - {name: HTTPS_PROXY, value: "http://proxy.example.corp:3128"}
```

These lines are merged into the existing `values.yaml`. That file already has a `tunnel` key holding the ID and domain, so he nests `client` under it and doesn't write a second `tunnel` key.